**A slow kiosk and the choice of model**

Visitors at a science museum tap a question into a kiosk and walk off before the reply appears. Rashid, the contractor who connected the kiosk to the Claude API, picked a model once and never revisited the decision.

His problem is latency, the delay in getting a response. One way to reduce it, according to the Claude Cookbook's Retrieval Augmented Generation guide (July 2, 2024), is to choose the appropriate Claude model. Anthropic's models differ in capabilities and performance characteristics, so the selection balances speed, intelligence and cost against specific needs. As an example from that time, Claude 3 Haiku was described as faster, more performant and more intelligent than Claude Instant 1.2. Rashid should decide how much intelligence short visitor questions require, then select the model whose speed and cost suit the kiosk.